To receive a session's events as a stream from the Claude Platform's beta Bedrock API, a client calls `GET /anthropic/v1/sessions/{session_id}/events/stream`, the operation named Stream Events. To obtain them as a list instead, it drops the final `/stream` segment and calls `GET /anthropic/v1/sessions/{session_id}/events`, which is named List Events. The HTTP method stays the same for both.